Claude Managed Agents sessions were the unit of work in Anthropic's internal defect-search benchmark. Its corpus, about 22 million tokens of Python package source, exceeds one context window, so it was divided into 201 parts. A model working without subagents opened one session per part, and each session received the findings gathered up to that point. Whatever the configuration, solo or orchestrated, the run closed with one additional session, using no subagents, whose job was to assemble the findings.